Before calling Claude through Google Cloud from Python, the environment needs Google auth support. The Anthropic Python SDK treats this as an optional dependency, so it is requested explicitly at install time for use with the `AnthropicGoogleCloud` client (Claude Models on Google Cloud, Anthropic managed). The command that installs the SDK together with that support asks pip for the extra called `google_cloud`:

```bash
pip install "anthropic[google_cloud]"
```